Hikers say the trail reports in an outdoor app are tiring to decode: clipped phrases, missing verbs, no link between one thought and the next. The app runs on Claude Opus 5.6, and the developer is about to add a paragraph to the system prompt demanding clearer prose.

Deleting text is the recommended first move. If writing from Claude Opus 5.6 is hard to follow, remove outdated style rules from the system prompt, such as rules telling the model to drop grammar for brevity. Rereading her prompt, the developer finds an old line that says to skip articles and full sentences to save space.

In Anthropic's testing, Claude Opus 5.6 wrote more naturally without such rules, which made its writing easier to read. She should ship the trimmed prompt for new conversations only, because a mid-conversation system prompt edit can return a 400 error.